**Recovery checklist: after a customer-managed encryption key comes back**

Use this list in a Claude Enterprise organization that encrypts plugin data with a customer-managed key and automates its plugins through the Plugins API. Restoring the key lifts every key-related restriction in that API, and the steps below pick up work that was interrupted.

1. **Confirm recovery with a read.** Call `GET /v1/organizations/plugins`. The encrypted fields (`display_name`, `description`, `manifest_version`, `release_notes`, `components`) should hold values again.
2. **Replace snapshots taken during the outage.** An export in which those fields were `null` for every plugin and version may reflect the missing key. It is no evidence that authors left the fields undeclared, so fetch the data again.
3. **Rerun stopped releases.** Jobs that uploaded a plugin or a new version during the outage were turned away with `400` and `cmek_key_disabled` or `cmek_key_network_blocked`. That block is now gone.
4. **Repeat refused deletes.** Any plugin in the library marketplace (the one the organization's first upload creates) whose delete returned `400 cmek_key_disabled` still exists. Its skills had to be withdrawn from claude.ai first, and that step needed the key. Send `DELETE /v1/organizations/plugins/{plugin_id}` again.
5. **Resume promotions, rollbacks, and file reviews.** Served-version changes and archive downloads no longer fail because of the key.
6. **Check the record.** The Compliance API Activity Feed is where Plugins API events are queried. Look for `claude_plugin_version_created` for stored versions, `claude_plugin_served_version_updated` for served-version changes, and `claude_plugin_deleted` for individual deletes. A write that changes no field or setting records nothing.